Before scripting an attach or detach in Claude Tag, ask two questions. Does the Bundle (the named set of access for Claude) belong to an on-call setup? Does that setup manage the Slack channel or workspace involved? A yes to either means that the Claude Tag API can't make the change. These fixed attachments are called on-call attachments, and Claude Enterprise organizations using the beta API have to plan around them.